**Worked example: revising a Managed Agents prompt and running the new version in Ruby**

A team has a coding agent in Claude Managed Agents and wants it to write tests. The agent, a reusable and versioned configuration, was created in setup with the Ruby SDK's `client.beta.agents.create`, using `name: "Coding Assistant"`, the Symbol `model: :"claude-opus-5-6"`, `system_: "You are a helpful coding assistant."` and a `tools:` array. The result, `agent`, carries an `id` and a `version`.

Because each version is fixed once made, the new prompt yields another version. The team passes the ID, the version it holds and the changed prompt:

```ruby
updated_agent = client.beta.agents.update(
  agent.id,
  version: agent.version,
  system_: "You are a helpful coding agent. Always write tests."
)
```

Next comes a session, which is a run of the agent in an existing environment. The typed `agent:` hash names the version that the update returned:

```ruby
session = client.beta.sessions.create(
  agent: {type: "agent", id: agent.id, version: updated_agent.version},
  environment_id: environment.id,
  async_tools: {type: "enabled"},
  title: "Quickstart session"
)
puts session.id
```

To see the version history with timestamps, the team pages through the list:

```ruby
client.beta.agents.versions.list(agent.id).auto_paging_each do |version|
  puts "Version #{version.version}: #{version.updated_at.iso8601}"
end
```

When the team decides to archive the agent, one call does it, and the response includes the `archived_at` timestamp:

```ruby
puts client.beta.agents.archive(agent.id).archived_at.iso8601
```